**What made Alter Domus pick Claude on Amazon Bedrock? Curious what their criteria were.**

Anthropic's case study names two criteria. The first was how accurately the model read the dense, varied financial documents that the fund administrator handles. The second was whether it could run on infrastructure the company already trusted. Claude running on Amazon Bedrock met both. Alter Domus was already on AWS, so building its AI platform there kept every document and every query inside the environment that its security and compliance controls already covered. The company designed governance and data protection into the platform from the start instead of adding them afterward.